A freelance developer wrote a playlist widget with MCP-UI, the community project for user interfaces on the Model Context Protocol (MCP). The widget talks to its host with message types like tool, intent and prompt. He worries that the standard leaves those messages with no equivalent.

SEP-1865 (MCP Apps, created 2025-11-21, Final) examined that custom message protocol as an alternative and chose MCP's JSON-RPC for communication between UI and host. The two are not disconnected: MCP-UI's message types can be translated to a subset of the JSON-RPC messages that the SEP proposes.

For the playlist widget, moving to MCP Apps therefore means mapping each tool, intent or prompt message to its JSON-RPC counterpart. The SEP describes MCP-UI as it was at the time and does not reflect later protocol changes, so he should take the message definitions from the current specification.